A product designer building an internal AI assistant notices that colleagues type long step-by-step instructions into it, and she wonders what the opening screen should invite instead. Ramp CTO Rahul Sengottuvelu described his company's target in Office Hours with Anthropic's Boris Cherny. Ramp focuses on the default experience, which he called "the iPhone experience": a person opens it up, finds a text box, and says what needs to get done, not how to do it.

"The prompts must be declarative," he said, meaning that Ramp does not want people instructing the agent to do a task in a certain way. His examples were "implement this feature," "fix this bug" and "help this person out." The motive he gave was wanting to talk to his agent the way he talks to a coworker. The designer could aim for one box that accepts requests as short as those.